**Cloud credentials are configured, but the Rust client isn't using them**

When default AWS or Google credentials exist yet a cloud platform client in the Claude API Rust SDK has not picked them up, check which constructor created it. Credential discovery happens with the platform's `from_env()` constructors, on `Client` or `ClientBuilder`. A client begun with `Client::builder()` skips the search entirely. The fix is to start from `from_env()`, as in this Amazon Bedrock example.

```rust
use anthropic::platforms::bedrock_mantle::ClientBuilder;

let client = ClientBuilder::from_env().region("us-east-1").build()?;
```